**Q: The Claude Security plugin declined a fix for one of my findings. I figure the rejected diff is saved in a scratch folder somewhere, so I can dig it out and finish it by hand. Where is it?**

It isn't saved. The Claude Security plugin for Claude Code does not keep a rejected fix attempt: neither its working tree nor its raw diff survives the run, because it was rejected. The note for the declined finding instead carries what blocked the attempt and the attempt's diffstat. The fix record, `patches.json`, has no field naming a scratch directory or a saved diff, since the whole working ground is removed once the products are written.